The head of digital operations at an insurer notices that many people start the claims form and never finish it. He asks what usually causes this and what tool addresses it. The Form Completion Assistant guide in the partner-built Zoom plugin, part of Anthropic's knowledge-work-plugins repository, frames his situation directly. It states the problem as high form abandonment rates due to complexity, confusion, or lack of confidence in data entry. Its proposed solution is to implement the Zoom Cobrowse SDK, which provides real-time visual guidance while privacy masking protects sensitive customer data. In practice, an agent joins the customer on the form and guides them, and masked fields are hidden from that agent. For further reading, the guide lists two related skills: the Zoom Cobrowse SDK and Customer Support Co-Browsing.